**We run Claude Code through Amazon Bedrock, and our account has only certain model versions enabled. Anything to watch for with Claude Security plugin scans?**

Watch the `sonnet` alias. Most agents in a Claude Security plugin scan run on your session's model, but a few supporting steps use the `sonnet` model alias. On a third-party provider such as Amazon Bedrock, Google Cloud's Agent Platform, or Microsoft Foundry, that alias can resolve to a different version than it does on the Anthropic API.

If your account can't use the version that the alias resolves to, pin your model versions, and include `ANTHROPIC_DEFAULT_SONNET_MODEL` among the ones you pin.